Records of Anthropic staff access are arriving for one workspace of a spreadsheet-formula helper, and nothing is arriving for the other two. The developer on call suspects a broken export.

Nothing is broken. The company offers Enterprise Frontier Safeguards (EFS) to its customers and turned EFS on in a single workspace. That action turned on Access Transparency, the Compliance API record of Anthropic personnel's access to your data, for that workspace only. The remaining workspaces in the organization carrying customer traffic get no records unless Access Transparency is already on for the whole organization.

The change is also one-way, because Access Transparency stays on permanently in the workspace where it turned on. Claude Platform, Claude Platform on AWS, and Claude Models on Google Cloud (Anthropic managed) all follow this per-workspace rule for companies that offer EFS.